**Decision guide: which way to rotate an MCP tunnel token on Kubernetes**

The tunnel token is the credential that a tunnel pod uses to connect. For MCP tunnels on Claude Platform (research preview) deployed with Anthropic's Helm chart, the rotation procedure depends on the provisioning mode.

**If the release uses programmatic access**, the chart's setup component does the work. Increment `tunnel.tokenVersion` in `values.yaml` and add `--set setup.force=true` to the upgrade, because the component runs during an upgrade only when forced:

```bash
helm upgrade mcp-tunnel \
  oci://us-docker.pkg.dev/anthropic-public-registry/charts/mcp-tunnel \
  --version 2.1.0 \
  -n mcp-tunnel \
  -f values.yaml \
  --set setup.force=true
```

No API token needs revoking afterward, as the component authenticates with Workload Identity Federation.

**If the release was provisioned manually** (`setup.enabled: false`), open the tunnel's detail page in the Claude Console and click **Rotate token**. Write the new value into the Secret and restart the Deployment:

```bash
kubectl -n mcp-tunnel create secret generic mcp-tunnel-token \
  --from-literal=tunnel-token='eyJ...' --dry-run=client -o yaml | kubectl apply -f -
kubectl -n mcp-tunnel rollout restart deploy/mcp-tunnel
```

**What separates the two** is a window of risk in the manual path. The old token stops being valid the moment the button is clicked. From then until the Secret holds the new token and the rollout has finished, a pod that restarts with the old one cannot reconnect, whether the cause is an eviction, a node drain or an out-of-memory kill. Run the two commands promptly after the click. A team with stricter availability requirements should choose programmatic access, where the chart performs the rotation atomically.